After copying a batch of library files into place, a freelance C++ contractor named Ines noticed that every filename ended in a version number and that no plain, unnumbered names sat beside them.

The Zoom Video SDK on Linux needs unversioned Qt5 symlinks, which are links with the trailing `.5` removed that point to the versioned files. The Zoom plugin's Qt5 dependencies guide, in Anthropic's knowledge-work-plugins repository, creates them inside `lib/zoom_video_sdk`:

```bash
cd lib/zoom_video_sdk
for lib in libQt5*.so.5; do ln -sf $lib ${lib%.5}; done
ls -la libQt5*.so
```

The loop takes each `libQt5*.so.5` file and links the shorter name to it. The last command verifies the result, and Ines should see entries such as `libQt5Core.so -> libQt5Core.so.5` and `libQt5Gui.so -> libQt5Gui.so.5`. The guide gives the same loop as the fix whenever symlinks are missing.